# Four fixed boundaries of the Claude Admin API

Automation plans go more smoothly when they start from what an interface refuses to do. The Claude Admin API lets Claude Console and Claude Enterprise organizations manage their resources programmatically, but several tasks stay manual or stay fixed whichever credential a script sends.

**Issuing keys.** No Admin API call produces a new API key. A person creates each key in the Claude Console, so a provisioning script has to stop and wait for that step.

**Editing keys.** Once a key exists, the Admin API offers three operations on it: read it, rename it, and change its status. An inventory report, a naming cleanup, or a status change fits within those operations. The API key endpoints serve Claude Console organizations; of the core resources, Claude Enterprise organizations have the members, invites, and organization info endpoints.

**Invite lifetime.** An invite is a pending offer to join the organization. It lapses after 21 days, and no setting makes that window longer or shorter. A team that invites people a month ahead of their start date will find the invites expired on day one, so the send date is the thing to adjust.

**Enterprise admins.** A Claude Enterprise (claude.ai) organization can't remove one of its admins through the Admin API. The removal happens in claude.ai organization settings, at https://claude.ai/admin-settings.

| Task | Where it happens |
| --- | --- |
| Create an API key | Claude Console |
| Read, rename, or change the status of a key | Admin API |
| Change the 21-day invite period | Nowhere; it's fixed |
| Remove a Claude Enterprise admin | https://claude.ai/admin-settings |